**What are `store.listen_database_url` and `store.migrate_database_url` for in self-hosted Claude Managed Agents, and when would I ever set them?**

Both apply only with `store.backend: postgres`, and each falls back to the value of `store.database_url` when unset.

`store.listen_database_url` (`CMA_STORE__LISTEN_DATABASE_URL`) is used for the single connection on which the server listens for notifications. `store.migrate_database_url` (`CMA_STORE__MIGRATE_DATABASE_URL`) is used by the server's `migrate` command.

Neither connection can be carried by a connection pooler running in transaction mode. So if your `store.database_url` points at such a pooler, the defaults would send both through it. In that case, give each setting a connection string that avoids the transaction-mode pooler.